**Automated Image Metadata at Wedia Group**

A digital asset management (DAM) system stores an organization's images and videos and makes them findable. Finding an asset depends on metadata, the descriptive information attached to each file, such as a caption or a list of the objects it shows. Wedia Group, a small software company based in Europe, provides DAM solutions and powers its platform with Claude in Amazon Bedrock. It uses Claude to improve metadata generation, multilingual support and the overall experience of its clients.

Wedia's clients include major enterprises and brands that generate thousands of images and videos every month, all of which have to be tagged, organized and made searchable. Before Claude, this tagging was manual. It consumed a great deal of time and left metadata inconsistent or incomplete. Olivier Grenet, Wedia's CTO and co-founder, said that some clients produce 20,000 to 30,000 images per month, and he summed up the difficulty in one sentence: "The real issue is finding the image." Wedia therefore needed accurate, detailed metadata generated automatically, at scale and in multiple languages for a global client base.

The company's answer was to integrate Claude into the DAM platform so that it analyzes and describes the images clients upload. A single click sends an image through Claude's vision capabilities and returns captions, object detection, a scene description and other attributes. According to Anthropic's case study of Wedia Group, the company became able to process 20,000-30,000 new client images per month with automated metadata, which removed a major bottleneck in its workflow.